**Keeping a turn limit and model choice through the v1 upgrade**

A workflow that limited turns and picked a model under the beta Claude Code GitHub Action can keep both choices in v1, but they change location. In v1, CLI options are written as command-line flags in one string. Take the values from the beta inputs, such as `max_turns` and `model`, and move them into `claude_args`.

```yaml
- uses: anthropics/claude-code-action@v1
  with:
    claude_args: "--model claude-sonnet-5 --max-turns 5"
```